**Claude's final response in tool use (Claude API)**

The final response in the tool use workflow is a regular text message from Claude that incorporates the information produced by the tool. Claude sends it after receiving the final request, which contains three things: the complete message history, the tool result block with the function's output, and the tool schema that defines the tool. If a current-time tool returned "12:47:13", Claude's text reply makes use of that time.